`java.net.Proxy` is the object that the Anthropic Java SDK's client builder takes in `proxy()` to set a proxy in code. It carries the proxy's hostname and port in an `InetSocketAddress`. The type `Proxy.Type.HTTP` handles HTTPS requests as well. For a proxy that demands a password, add a call to `proxyAuthenticator()` on the same builder.

```java
import java.net.InetSocketAddress;
import java.net.Proxy;

AnthropicClient client = AnthropicOkHttpClient.builder()
    .fromEnv()
    .proxy(new Proxy(Proxy.Type.HTTP, new InetSocketAddress("proxy.example.com", 8080)))
    .build();
```